**Q: `Messages.CountTokens` on my Go Bedrock client returns 400. I pass an ID that starts with `us.`. Is this an SDK bug?**

This matches a known Amazon Bedrock restriction. When the Anthropic Go SDK added token counting to its Bedrock client in version 2.23.0 (2026-12-16), Bedrock counted tokens for some models only, and it identified them by foundation model ID. A `us.` inference profile ID got a 400 answer, and so did any model outside the supported set.

Pass the foundation model ID in the token counting request instead of the `us.` inference profile ID. If the call still returns 400, the model may be one that Bedrock does not count tokens for. The restriction applies to `Beta.Messages.CountTokens` too, since both methods call Bedrock's CountTokens API.